**Stopping an agent from opening links that users paste**

*I'm new to Claude Managed Agents. People paste links into their messages, and I'd rather the agent didn't open them. Is there a switch, and can it take a list the way the tool filters do?*

There is a switch, and it takes no list. In the web_fetch tool's config, `url_sources.user_input` determines whether URLs in the text of user messages may be fetched. It has two values: `"all"`, which is the default, and `"none"`. The `only` and `except` forms are not accepted here.

```json
{"name": "web_fetch", "url_sources": {"user_input": "none"}}
```

The object form `{"type": "none"}` means the same as the string. Place the entry in the `configs` array of `agent_toolset_20260401` when calling `POST /v1/agents`, a beta endpoint that requires `managed-agents-2026-04-01` in the `anthropic-beta` header.